**Receive mode, step 2, of the ip-legal cease-desist skill**

Step 2 of receive mode in the cease-desist skill (ip-legal plugin, Anthropic's claude-for-legal repository) is a structured read of an incoming cease-and-desist letter's assertion, not a legal opinion. It covers rights validity; plausibility of confusion, similarity or infringement; overbreadth; timing; and forum, meaning where the sender would sue and whether a declaratory judgment opportunity exists. Asserted registrations are checked in USPTO TSDR, EUIPO eSearch and Copyright Office records, and any that look dormant or not in force are flagged. Common-law claims are judged on the evidence the sender actually cites.